An execution log from Claude Code may lack a result event, so code that wants the final answer needs a second route. The first choice is the latest event of type `result` whose `result` is a string, found by walking from the end. Failing that, the latest `assistant` event with text supplies its `text` blocks, joined by newlines. The PR review script in the `anthropics/claude-code-base-action` README follows this order, and its fallback is:

```js
if (!review) {
  for (let i = executionLog.length - 1; i >= 0; i--) {
    const entry = executionLog[i];
    if (entry?.type !== 'assistant' || !Array.isArray(entry.message?.content)) {
      continue;
    }

    review = entry.message.content
      .filter((block) => block?.type === 'text' && typeof block.text === 'string')
      .map((block) => block.text)
      .join('\n');

    if (review) {
      break;
    }
  }
}
```